**Q: I assumed the retry wrapper in the Zoom plugin's Recording Download Pipeline retries every failure, including a "not found" response. Is that how it works?**

No, an HTTP 404 is the exception. The Recording Download Pipeline guide, from the partner-built Zoom plugin in anthropics/knowledge-work-plugins, classes a 404 during a recording download as a permanent error that should not be retried. Its `downloadWithRetry` function uses the `async-retry` package, which hands the wrapped function a `bail` callback for giving up early. When the caught error has status 404, the code calls `bail` with a new error reading "Recording not found" and then returns:

```javascript
// Don't retry on permanent errors
if (error.response?.status === 404) {
  bail(new Error('Recording not found'));
  return;
}
```

Other errors are rethrown and retried.